An agent in Claude Managed Agents that can launch background, multi-phase runs of many agents is also told when to launch one. That guidance is written as a line in the system prompt, which lives in the agent's `system` field. The line accompanies `workflows: {type: "enabled"}` in the `multiagent` configuration, and together the two make up the setup for dynamic workflows.